**Q (terse):** Claude Java SDK. Imports for text, tool-use and tool-result block params? Non-beta.

**A:** All of them are in `com.anthropic.models.messages`, the Claude API Java SDK's package for non-beta request and response types. The content block parameter classes there are `TextBlockParam` for text, `ToolUseBlockParam` for tool use, `ToolResultBlockParam` for tool results, and the general `ContentBlockParam`.

```java
import com.anthropic.models.messages.ContentBlockParam;
import com.anthropic.models.messages.TextBlockParam;
import com.anthropic.models.messages.ToolResultBlockParam;
import com.anthropic.models.messages.ToolUseBlockParam;
```

This package pairs with `client.messages()`, so these four imports fit requests sent on that path, next to the non-beta `MessageCreateParams` from the same package. Calls made through `client.beta().messages()` draw their types from `com.anthropic.models.beta.messages` instead.